**Q: I'm new to Claude Managed Agents. When my app sends a chat message to an agent, what is really happening?**

Your app appends an event to a log. Anthropic's Research Desk workshop (GitHub repository anthropics/cwc-workshops) teaches it this way: "A conversation is an event log; messages are events you append." Sending a chat message means appending one `user.message` event to the agent's session.

This is the workshop's first coding exercise, the stub labelled `TODO(workshop-1)`. It sits in the `sendToHead` function of `src/lib/orchestrator.ts`, where you send a `user.message` event to the session of the head of research, the agent you chat with in the workshop's web console. Reading the reply is a separate step, done in TODO 2 by streaming the session's events.